**I have no access to the usage and cost reports for our Claude API account. How am I supposed to measure any savings?**

Log usage from inside your application. If your code doesn't already record this field for each call, start there:

```
response.usage
```

Adding that logging counts as a free win in its own right, meaning a change that costs no output quality, and it can ship as its own diff. More importantly, it becomes your measurement channel: when the usage and cost reports aren't available, every later cost change, whether caching, token trimming or an effort adjustment, is measured from what this logging records.